Kwame administers Claude Enterprise for a shipping insurer that has just formed a claims automation team. He wants a script to set up a named collection of people for the team, then confirm that it exists among the others.

In the Claude Platform Organization API, that collection is an RBAC Group, and it lives in the Claude Enterprise tenant. Create RBAC Group makes one:

```
POST /v1/organizations/rbac_groups
```

A group created via the API has source type `"direct"`, whereas a group provisioned by an identity provider has source type `"scim"`. Kwame's new group will therefore be `"direct"`. To check the result, he can list the tenant's RBAC Groups or retrieve one by ID:

```
GET /v1/organizations/rbac_groups
GET /v1/organizations/rbac_groups/{rbac_group_id}
```